**Design note: keys for a Claude Tag automation**

*Context.* We are a Claude Enterprise organization building two jobs on the beta Claude Tag API, which manages Claude Tag in Slack. A reporter lists the current configuration. An updater applies changes.

*Scopes.* The API accepts an Enterprise Admin API key that carries `read:claude_tag`, `write:claude_tag`, or both, and recognizes no other scope for access. Reads map to `GET`, and writes map to `POST` and `DELETE`.

| Job | Methods used | Scope |
| --- | --- | --- |
| Reporter | `GET` | `read:claude_tag` |
| Updater | `POST`, `DELETE` | `write:claude_tag` |

*Can the updater see its results?* Write access does not include read access, so the updater cannot call a `GET` endpoint. It can still log what it did, because the response to a change contains the changed resource even when the key has only `write:claude_tag`. If the updater later needs to look things up before writing, its key needs both scopes.

*Organization targeting.* Neither job needs an organization setting. Each key must belong to the Claude Enterprise organization as a whole, requests act on that organization, and none of them names one. Our shared HTTP wrapper sends `anthropic-workspace-id`, which is harmless: the Claude Tag API disregards it, as Claude Tag has nothing that belongs to a Claude Platform workspace.

*Out of scope.* No key unlocks the tasks that remain in claude.ai, so the runbook assigns them to a person. They include managing Claude Tag spend limits, deleting a Claude Tag Bundle (the resource attached to channels or workspaces), connecting or disconnecting a Slack workspace or Enterprise Grid, and editing the organization's Slack defaults on the **Slack** page of Claude Tag settings. The same goes for any setting beyond the API's six.